The roadmap-update skill in Anthropic's Product Management plugin gives six practices for managing dependencies. Every dependency is listed explicitly in the roadmap and assigned an owner who is responsible for resolving it. Each gets a "need by" date, meaning when the depending item needs it resolved, and a contingency plan for the case where it slips. The skill also advises building buffer around dependencies, which it calls the highest-risk items on any roadmap, and flagging early those that cross team boundaries, because they require coordination.